A credential can be saved in Claude Tag and still be unusable by Claude in Slack. This happens when the credential exists in storage but there is no allow rule that sends it anywhere. An admin resolves it by clicking **Enable** next to the credential and confirming, which lets Claude reach the relevant hosts with that credential attached. Until then, the credential on the connector, Claude's own account for that tool, carries the label **Not enabled**.